**Q: We're a Java and PHP shop with a few dozen microservices in separate repos. Does Anthropic's "large codebase" guidance for Claude Code cover us?**

Yes, on both counts. In its May 14, 2026 article on how Claude Code works in large codebases, Anthropic uses "large codebase" for a wide range of deployments: monorepos with millions of lines, legacy systems built over decades, dozens of microservices across separate repositories, or any combination of these. The term also includes codebases in languages that teams don't always associate with AI coding tools, and the article lists C, C++, C#, Java and PHP. Anthropic's claim, as of that date, is that Claude Code performs better than most teams expect in those cases, particularly as of recent model releases.